**Linked billing** is part of Claude Platform OAuth and is in beta on the Claude API. With it, the people who use a product can cover that product's Claude usage from their own Claude organization. The developer registers an OAuth app for the product, and each customer links their organization to that app a single time. From that point the payer is not fixed: the developer picks, request by request, whether the developer or the customer pays.